Two agents at a crop-monitoring company mount the same GitHub repository, yet only one of them follows the irrigation-report procedure stored there. The folder layout is correct and both sessions run in cloud sandboxes, so the next thing to compare is tool configuration.

In Claude Managed Agents (beta), procedures stored at `.claude/skills/<skill-name>/SKILL.md` in a mounted repository are called repository skills, and the platform scans for them at session start. That discovery relies on the `read` tool from the agent toolset. The tool is enabled by default, so an agent whose tools were left alone needs no extra setup. An agent with `read` disabled doesn't load repository skills, even when its session includes the `github_repository` resource. The second agent needs `read` enabled and a new session, since the scan runs once, when a session starts.